At a university library, Ingrid has written a small program that processes documents, and she launches it by typing `uv run main.py`. She wants Claude Code to use it while she works on the catalog scripts, and she'd like it listed under the plain name `documents`.

Her program is an MCP server, meaning it offers functionality to Claude through the Model Context Protocol, so it gets added with the `claude mcp add` command. The general form takes a server name followed by the command that starts the server. For Ingrid's case the exact line is:

```bash
claude mcp add documents uv run main.py
```

Here `documents` is the server name, and `uv run main.py` is the start command. After this registration, Claude Code connects to the `documents` server automatically at startup.